**Multimodal PDFs in RAG embeddings**

Multimodal PDFs, such as slide decks that mix text with charts and graphs, can cause problems when they are introduced into the embeddings of a RAG (retrieval-augmented generation) system. The Claude Cookbook lists this as a limitation of working with the PDF directly. Its workaround is to call the Claude API with `claude-sonnet-5-5` and use the model's vision capabilities to convert the deck into a text representation, which then takes the place of the PDF.